**Troubleshooting Zoom RTMS: symptoms, causes and fixes**

Zoom Realtime Media Streams (RTMS) delivers live Zoom media to a backend through a signaling WebSocket and a media WebSocket, starting when a webhook announces the stream. The zoom-rtms skill, shipped with the partner-built Zoom plugin in anthropics/knowledge-work-plugins, flags several critical pitfalls. They are arranged here by what a developer would observe.

**An existing connection gets kicked out.** RTMS permits only one connection, and a newer one displaces the one already open. The fix is to track which sessions are active.

**Duplicate connections appear.** When the webhook handler is slow to answer, Zoom retries, and those retries produce duplicate connections. Send HTTP 200 right away, for example with `res.status(200).send()`, and start connecting afterwards.

**The connection dies.** Check the heartbeat, which is mandatory. The client has to answer `msg_type` 12 with `msg_type` 13, and the connection does not survive otherwise.

**A dropped stream never comes back.** RTMS has no automatic reconnection, so recovering is the developer's responsibility. Timing matters when writing that logic. The March 2026 protocol changes raised the media socket's keep-alive timeout to 65 seconds from 35, whereas the signaling figure remains around 60 seconds.

**One participant's video replaces another's.** This is expected in the single-participant mode added in March 2026, which is enabled by setting `data_opt` to `VIDEO_SINGLE_INDIVIDUAL_STREAM`. That mode streams one person's camera feed at a time, and a new `VIDEO_SUBSCRIPTION_REQ` overrides the previous choice.